A life scientist who has never worked with AI can still enroll in Claude Academy's program on AI-fluent research, because it asks for no previous AI experience. Bench researchers, computational researchers and clinical researchers are all part of the intended audience, as working scientists in the life sciences. The course that serves them is AI Fluency for Scientists (beta).